**We don't have a contract lifecycle tool hooked up to Cowork. Will /review-contract still run, or does it stall at the routing part?**

It will still run. The /review-contract skill belongs to Anthropic's Legal Productivity Plugin, published in the anthropics/knowledge-work-plugins repository on GitHub, and its workflow ends with Step 8, CLM Routing. CLM stands for Contract Lifecycle Management. That step is conditional: it applies only when a CLM system is connected via MCP. The skill's instruction for everyone else is one line: "If no CLM is connected, skip this step." The earlier steps, such as clause-by-clause analysis, redline suggestions and the business impact summary, come before Step 8 and are not marked with that condition.